Lucia runs a two-person startup and wants the code searching that Claude Code does on her behalf to use a cheaper model than her main conversation.

That searching is done by Explore, a built-in subagent for file discovery and codebase exploration. A user or project subagent named `Explore` overrides the built-in and keeps its own `model` field, so defining one with `model: haiku` moves exploration to a lower-cost model:

```markdown
---
name: Explore
description: Searches and analyzes the codebase without making changes.
tools: Read, Grep, Glob
model: haiku
---

You find relevant files and code, then summarize what you found.
```

The file goes in `~/.claude/agents/` for every project, or in one project's `.claude/agents/`. One exception applies: on a self-hosted runner with `--trust-workspace false`, Claude Code v2.1.349 and later ignore a project subagent that has a built-in name.